Connecting a Ruby service to Claude Platform on AWS takes two gems and a workspace ID. The gems are `anthropic`, which already contains the client, and `aws-sdk-core`, which the client requires. The workspace ID is either passed as `workspace_id:` at construction or set in the `ANTHROPIC_AWS_WORKSPACE_ID` environment variable. The class in the Anthropic Ruby SDK that does this work, available in beta, is `Anthropic::AWSClient`.

```ruby
aws_client = Anthropic::AWSClient.new(workspace_id: "example-workspace-id")
```